The head of IT at a hospitality group gets one question from two directions. The board asks whether letting Claude load packaged instructions is safe at all. A front-desk manager asks whether the guest-email pack she found last week can go live.

Those packs are Agent Skills, directories built around a `SKILL.md` file, and enterprise governance of them treats these as two distinct security questions. The board's question, whether Skills are safe in general, concerns platform-level security, which the security considerations in the Agent Skills overview address.

The manager's question concerns one specific Skill and needs vetting before deployment is approved. First comes a risk tier assessment, which checks the Skill against indicators such as code execution and network access, each rated High or Medium. Then comes a review checklist, beginning with reading everything in the Skill's directory.